**Pointing Claude at a tricky input**

A tweet cheering a flight delay uses upbeat words but deserves the label Negative. A sentiment prompt for Claude can prepare for it with a warning first and a demonstration second:

```
Be especially careful with tweets that contain sarcasm.
For example:
<sample_input>
Oh yeah, I really needed a flight delay tonight! Excellent!
</sample_input>
<ideal_output>
Negative
</ideal_output>
```

The opening line tells Claude what to look out for, and the tagged pair shows the right answer. Adding context followed by an example is the way to handle a corner case in a prompt.